How often a Claude Code hook should run points to which event it belongs on. Work tied to each tool call within the agentic loop goes on `PreToolUse` or `PostToolUse`, keeping in mind that `EndConversation` calls bypass both. Work tied to each conversational turn goes on `UserPromptSubmit`, `Stop`, `StopFailure` or `Interrupt`. Work tied to the session as a whole goes on `SessionStart` or `SessionEnd`. These groupings are the three cadences of Claude Code's hook events.